**Q: Getting "File rewinding is not enabled". When does this fire?**

It appears when you attempt a non-interactive rewind, that is, restoring files to an earlier checkpoint, without file checkpointing enabled. Two situations trigger it. One is running the bare Claude Code CLI as `claude -p` with the `--rewind-files` flag. The other is running a Claude Agent SDK session whose options don't enable checkpointing, and that includes a resumed session.

For the SDK case, set `enable_file_checkpointing=True` (Python) or `enableFileCheckpointing: true` (TypeScript) on the session doing the rewind. For the bare CLI, set the environment variable `CLAUDE_CODE_ENABLE_SDK_FILE_CHECKPOINTING=true` when running the command.